A car-rental firm assumes that any OAuth-protected MCP server will let its fleet-damage agent sign in without a stored secret. Before building, the developer should confirm two things.

First, the server. Workload authorization grants (WAG), the Claude Managed Agents feature that lets an agent call an MCP server as itself, only work when that server supports them. For a vendor's server, its documentation says whether it does. For a server that the firm runs, the firm has to make it accept the grants.

Second, the agent has to declare the MCP server. The `wag` credential stored in a vault then points to the same place: its `mcp_server_url` is the server's `https` URL as declared on the agent.

```json
{"type": "wag", "mcp_server_url": "https://mcp.example.com/mcp"}
```

WAG is in beta on the Claude API, and the organization needs to request access.